**`ask` rule for a single command in Code Mode**

An `ask` rule makes a specific command prompt you in auto or `bypassPermissions` mode, where code from Claude Code's experimental Code Mode can otherwise run without a prompt. This rule, saved in `~/.claude/settings.json`, covers commands that start with `git push`:

```json
{
  "permissions": {
    "ask": ["Bash(git push *)"]
  }
}
```

You're prompted only for the forms of the command that the rule matches. To test it, start a new auto mode session in a repository with no remote and ask Claude to run `git push origin main`. A prompt for that command appears.